**When a gateway's model takes fewer output tokens than Claude Code requests**

A model behind a gateway may accept fewer output tokens than Claude Code asks for, producing an error that names the limit. How Claude Code reacts depends on the version. In 2.1.329 (November 19, 2026), no automatic retry happened, because that release removed the one added in 2.1.326; the recommended fix was to set the environment variable `CLAUDE_CODE_MAX_OUTPUT_TOKENS` to that limit. Release 2.1.330 (November 20, 2026) undid this change and restored the automatic retry for cases where `max_tokens` exceeds a model's or gateway's limit.